**We've got one engineering team that's eager to try Claude Code Remote Control and a few others that definitely aren't ready yet. I assumed enabling it on Claude Enterprise would switch it on for the whole company at once. Is that right?**

No, you don't have to enable it company-wide. In Claude Enterprise, Remote Control and Claude Code cloud sessions are permissions inside custom roles, so access follows the role. Anthropic describes the purpose this way: you can "roll them out to the teams that are ready instead of the whole organization at once." In your case, you would give the permission to the custom role your eager team uses and leave it off the roles held by the other teams. The same approach works for cloud sessions.